**How a host renders third-party UI safely**

A chat application that displays an interface written by an outside developer needs protection in case that developer is not fully trustworthy. The protection comes from containment: the third-party code is kept away from the parent page and from cookies, and it has no way to break out of its container. For Model Context Protocol (MCP) hosts, the container is a host-controlled sandboxed iframe. This is where MCP Apps run, and it is why complete trust in the server author is not required to show them.